Auditing a domain, fixing its technical issues and closing gaps in its backlinks (links from other sites) are among the tasks that a marketer may want to carry out through Claude. Others are choosing the right keywords to target, following how competitors perform, watching paid search moves and spotting market shifts early. All seven uses are claimed in the Claude marketplace listing for the Semrush plugin.